**Capping each developer's Claude Code spend on a cloud provider**

Suppose an organization runs Claude Code on Microsoft Foundry, Amazon Bedrock, or Google Cloud's Agent Platform and wants both to see each person's usage and to limit each person's spend. One self-hosted component handles both needs: it attributes usage to users, applies spend limits per user, and supplies OTLP metrics that include token counts. Anthropic's analytics dashboards don't report on usage from these providers, so the data has to come from elsewhere. The component that offers this combination is the Claude apps gateway.